Anthropic's 2026 Agentic Coding Trends Report gives organizations planning their 2026 priorities a list of four areas that it says demand immediate attention. They are mastering multi-agent coordination, scaling human-agent oversight, extending agentic coding beyond engineering, and embedding security architecture in agentic system design. Agentic coding here refers to software development in which people orchestrate AI agents that write the code.